**Q: In the Zoom plugin's `reconcileLaggingMeetings` example, stale meetings get repaired in parallel, right? And what counts as stale?**

No, they are handled one after another. The example scheduler, from the Zoom plugin's reference "Distributed Meeting Creation and Event Processing with Fallbacks" in anthropics/knowledge-work-plugins, first asks the state store for lagging meetings, meaning those whose stored state has fallen behind. Its call `listLagging(5 * 60_000, 250)` passes an age in milliseconds, which works out to 5 minutes, and a limit of 250 meetings. A plain `for` loop then awaits `reconcile(meetingId, hostUserId)` for each result, so one meeting finishes before the next begins.

```ts
const lagging = await deps.stateStore.listLagging(5 * 60_000, 250);
for (const item of lagging) {
  await deps.reconcile(item.meetingId, item.hostUserId);
}
```